Rather than writing your own AWS SigV4 request signing, assembling a base URL from the AWS region, and attaching the `anthropic-workspace-id` header by hand, you can let the SDK do all of it for Claude Platform on AWS. The platform-specific client is currently beta. Go code creates it with `anthropicaws.NewClient()`, Rust uses `aws::Client`, Ruby `Anthropic::AWSClient`, PHP `Anthropic\Aws\Client`, Java `AwsBackend`, C# `AnthropicAwsClient`, TypeScript `AnthropicAws`, and Python `AnthropicAWS`.